# Decision guide: which address and workspace setting for Managed Agents Send Events?

Send Events is the beta Claude Managed Agents endpoint that delivers events, such as user messages, to a session. Its route is `POST /v1/sessions/{session_id}/events`. The full address depends on the platform you call, and so does the place where the workspace is named.

**You use the Claude API.** Post to `https://api.anthropic.com/v1/sessions/$SESSION_ID/events`. The session ID is the only variable in this URL.

**You use Claude Platform on AWS.** Post to `https://aws-external-anthropic.$AWS_REGION.api.aws/v1/sessions/$SESSION_ID/events`. Your region is part of the hostname. The workspace is absent from the URL and travels in a header:

```bash
-H "anthropic-workspace-id: $ANTHROPIC_AWS_WORKSPACE_ID"
```

**You use Google Cloud (Anthropic managed).** Post to this longer address:

```
https://claude.googleapis.com/v1/projects/$ANTHROPIC_GOOGLE_CLOUD_PROJECT/locations/global/workspaces/$ANTHROPIC_GOOGLE_CLOUD_WORKSPACE_ID/invoke/v1/sessions/$SESSION_ID/events
```

Here both the Google Cloud project and the workspace ID are path segments, and the location segment shown is `global`.

| Platform | Host | Where the example names the workspace |
|---|---|---|
| Claude API | `api.anthropic.com` | Not named |
| Claude Platform on AWS | `aws-external-anthropic.$AWS_REGION.api.aws` | `anthropic-workspace-id` header |
| Google Cloud (Anthropic managed) | `claude.googleapis.com` | URL path |

Your choice of platform does not affect the payload. All three calls send identical JSON, an `events` array containing a `user.message` event. Beyond the URL and the workspace setting, the authentication method is the one other thing to change, and every address still ends in `/v1/sessions/$SESSION_ID/events`.